A developer with an ultrawide monitor drags the Claude Code panel in VS Code across half the screen, but the conversation doesn't use all the room. Long plans feel cramped in their tab too.

One setting addresses both complaints: `claudeCode.transcriptWidth`. Claude Code 2.1.349 (December 16, 2026) added a `full` option to it, which lets the chat fill the panel in the new look. The same release changed the plan tab to follow this setting in the new look, so plans can be wider than before.

She sets it in her VS Code settings:

```json
{
  "claudeCode.transcriptWidth": "full"
}
```

Both changes were made for the new look of Claude Code in VS Code, so that is the look she uses to get the wider chat and the wider plan tab.